Anthropic's May 2026 Claude Cowork study collected its data with a privacy-preserving analysis tool that keeps all user information anonymous. According to the methodology in "How people are using Claude Cowork," no individual session was read by a human analyst. Anthropic worked only with aggregate statistics at the level of categories of work, which an automated system assigned.